Screenshots of Console charts are how a veterinary-clinic scheduling startup answers every question about its Claude spending. The developer wants to automate this and asks what programmatic reporting can cover.

For Claude Console organizations, the legacy Usage and Cost API exposes historical data through `/v1/organizations/usage_report/messages` and `/v1/organizations/cost_report`, using Admin API credentials. Five use cases are common:

- **Daily usage reports** track trends in token consumption.
- **Cost attribution** allocates expenses by workspace for chargebacks, where each team is billed for its share.
- **Cache efficiency** reports measure prompt caching and help optimize it.
- **Budget monitoring** sets up alerts for spending thresholds.
- **CSV export** generates reports for finance teams.

Detailed implementations are in the Claude Cookbook at `platform.claude.com/cookbook`. Because this startup's integration would be new, the recommended API is the Usage and Cost Analytics API, which is in beta and has more grouping and filtering dimensions.